**Does the law-student case-brief skill always produce the same length of brief? I like mine really short.**

No, the depth follows your own format. The `/case-brief` skill, part of the law-student plugin in Anthropic's claude-for-legal GitHub repository, tells Claude to read your outline and brief preferences from this file and match them:

```
~/.claude/plugins/config/claude-for-legal/law-student/CLAUDE.md
```

The skill recognizes that students differ. Some want a one-line brief made up of the rule plus the citation, and others want full treatment of the case. If your recorded preference is the one-line style, Claude is instructed to work at that depth. The skill is invoked as `/law-student:case-brief`, and by default it scaffolds the brief with questions while you write the content.